**Crash reports that bury the question**

"Which devices crash most on level 12?" asks a producer at a mobile game company. The crash tool returns enormous dumps, and the developer has been trimming them by hand so they don't flood the conversation with Claude Sonnet 5.

Programmatic tool calling makes the trimming unnecessary. Claude writes code that calls the crash tool from a code execution container (tool version `code_execution_20260120` or later). That code filters and aggregates the large output, or writes it to files, and only the final output enters the context window. Here the script can keep level 12 rows, count them by device, save the full dump to a file and output a short ranking.

Tool results from programmatic calls do not count toward input or output token usage. Only the final code execution result and Claude's response count.